# Questions from a new Claude Duet user

**What is Claude Duet?**
Claude Duet (research preview) is a proactive agent from Anthropic that you message like a trusted coworker. It runs on your Claude account and is a separate app from the Claude app.

**My colleague has it. Does that mean I can use it too?**
Not necessarily. During the research preview, access depends on your plan and on your country. Check the help center, which lists who can get access.

**How do I find my way around the phone app?**
Look at the bottom of the screen, where three tabs help you keep track of work: Chat, Tasks, and Make. Beyond those tabs, you can add channels to hold separate topics.

**Do I start a new conversation for every request?**
No. The Chat tab keeps your main thread in one place, and Claude Duet picks up where you left off. A quick reply and a weeklong project both begin in that ongoing thread.

**Does Claude Duet use my plan's limits?**
Yes. Your requests draw on your plan's limits, and so does the work Claude Duet does in the background.

**What counts as background work?**
The morning brief is one example: each morning Claude Duet sends a short brief on the most important items in your email and calendar. Its check-ins are another example.

**Why did I reach my limit sooner than I used to?**
Background work counts toward your usage, so you may hit your limits earlier than you would with chat alone. The help center explains pricing and usage limits.